`client.beta.deployments.create()` appears in the Deal Desk starter README, from Anthropic's Claude Managed Agents workshop, as a stretch idea for scheduled deployments. Given a cron schedule, it re-runs the agent on a cadence, and the README names a daily portfolio re-evaluation as a good fit. A separate stretch idea is to tighten the outcome rubric stored in `seed/outcomes/outcome-schema.json` and watch the grader become pickier.